**In-app Workforce Identity sign-in: the data Claude Code sends**

In-app Workforce Identity sign-in, in Claude Code 2.1.345 and later under an Enterprise Admin Console connection, involves two recipients. Claude Code sends the sign-in's authorization code and refresh token to the organization's identity provider, which returns an ID token. Claude Code passes that ID token to Google at `sts.googleapis.com`, along with the **Workforce Identity audience** and the **Workforce Identity billing project**. If the billing project field is empty, the **GCP project ID** takes its place. Google answers with a Google Cloud access token.